Before the new term, a curriculum coordinator has to prepare short math assessments for several year groups, each one matched to the topics being taught and to the standards her school follows. She also wants the results to show what students understand well and where they hold mistaken ideas. The Eedi plugin in the Claude marketplace is described as covering each of these needs. According to its listing, users can quickly find questions aligned to their topics and standards, build sets of quizzes, and reveal student strengths and misconceptions. The questions are what Eedi calls Diagnostic Questions, which the listing says go beyond right and wrong to reveal student thinking. She would start by choosing "Add to Claude" on Eedi's marketplace page.